To confirm that an Azure workload is correctly federated with the Claude API, look for three signs in the token exchange response: a `200` status, an `access_token` carrying the prefix `sk-ant-oat01-`, and an `expires_in` field counted in seconds. Together they show that Anthropic accepted the JSON Web Token issued by Microsoft Entra ID. The request that produces this response is the Workload Identity Federation exchange at `POST /v1/oauth/token`.